**Screenshot size: two rules for a scaling driver**

Screenshot size in the beta computer toolset (Anthropic's Python and TypeScript SDKs) is chosen by the driver. When it differs from the display's size, keep it identical for every full screenshot in the session, and match the display's aspect ratio. A 1280x720 capture of a 2560x1440 display satisfies the second rule, and Claude's point `[640, 360]` then corresponds to display pixel `(1280, 720)`.

```python
SCREENSHOT_SIZE = (1280, 720)  # the size of every full screenshot the driver returns
DISPLAY_SIZE = (2560, 1440)
```